**`npm run build` for the TypeScript MCP weather server**

`npm run build` builds the TypeScript weather server example for the Model Context Protocol (MCP), and running it is a very important step in getting the server to connect. An MCP host, such as Claude for Desktop, launches the server by running `node` on the built file `build/index.js`, so the build has to come before the host is pointed at the server.

```bash
npm run build
```